"Make this feel more strategic" produced three different, unsatisfying rewrites for an operations manager. Asking for a table worked on the first try. He suspects there is a rule behind the difference and wants to learn it.

The Claude Academy course "AI capabilities and limitations" calls this property Steerability: how much control instructions really give over a model. Short, concrete, verifiable asks such as "respond as a table" or "under 100 words" work reliably. Steering starts to slip with long reasoning chains, abstract requests and demands for native precision. The course names two steerability failures to recognize: reasoning drift and letter-over-spirit. Its two lessons on the property help learners tell tight instructions from loose ones and rewrite a wobbly instruction into one the model can follow. The manager's abstract request is a candidate for that rewrite.